`workflow_run_id` is nullable on the `workflow_run.error` event in Claude Managed Agents (beta). The event serves two situations in dynamic workflows, the runs an agent starts inside a multiagent session. With an ID present, it describes an error in an existing run. With `null`, no run was created, which is the case for a start the server refused. A Python handler can branch on the value:

```python
def describe(workflow_run_id, error):
    if workflow_run_id is None:
        return f"start refused: {error['type']}"
    return f"run {workflow_run_id} error: {error['type']}"
```